A karaoke-venue chain's admin panel has a dropdown for picking the model that analyzes uploaded song-request logs. The developer wants it to offer only models that can work with attached files.

Mounting files in a Claude Managed Agents session (beta, header `managed-agents-2026-04-01`) supports these models:

- Fable: `claude-fable-5-2`, `claude-fable-5-1`, `claude-fable-5`
- Mythos: `claude-mythos-5-2`, `claude-mythos-5-1`, `claude-mythos-5`, `claude-mythos-preview`
- Opus: `claude-opus-5-6`, `claude-opus-5-5`, `claude-opus-5`, `claude-opus-4-8`, `claude-opus-4-7`, `claude-opus-4-6`, `claude-opus-4-5-20251101`
- Sonnet: `claude-sonnet-5-6`, `claude-sonnet-5-5`, `claude-sonnet-5`, `claude-sonnet-4-6`
- Haiku: `claude-haiku-5-5`, `claude-haiku-4-5-20251001`

That makes twenty entries for the dropdown. Two of the IDs end in a date, `claude-haiku-4-5-20251001` and `claude-opus-4-5-20251101`, and the dropdown should store them exactly as written here.